The tone and conventions of Anthropic's monthly financial review are not those of its board deck, because the two serve different audiences. Alice Fong, who works on both in corporate finance and strategy, wants the memory behind each to reflect that difference so that Claude produces fitting content. Her solution is two separate Claude Cowork projects, one devoted to the monthly review and one to the board deck.